**Briefing: what a Python user gets from `/new-sdk-app`**

**Subject.** `/new-sdk-app` is a slash command in the agent-sdk-dev plugin, published in Anthropic's claude-plugins-official repository. This briefing covers what it directs Claude to do when the user chooses Python for a new Claude Agent SDK application.

**Project files.** Dependencies are handled by creating a `requirements.txt` or by running `poetry init`. Further configuration files are optional and are added only where needed. The starter program is `main.py`, which holds a basic query example along with proper imports and basic error handling.

**Version policy.** The lookup happens before the install. Claude is told to find the newest release through WebSearch, WebFetch or the package's PyPI page at https://pypi.org/project/claude-agent-sdk/, and to let the user know which version is going in. Dependencies are always to be the latest stable versions, and the installed version is verified afterward.

**Installation.** The PyPI package is named `claude-agent-sdk`. The first line below installs it, and no version suffix is needed because pip takes the latest by default. The second line shows what was installed.

```bash
pip install claude-agent-sdk
pip show claude-agent-sdk
```

**API key handling.** The project receives a template file, `.env.example`, with a placeholder value:

```
ANTHROPIC_API_KEY=your_api_key_here
```

The `.env` file is listed in `.gitignore`. Claude is also expected to explain how the user can get a key from https://console.anthropic.com/.